Freelancers on a design-gig marketplace sometimes get a red "Message not sent" banner and retry the same text five times. The Claude API moderation call behind the banner returns more than the interface shows.

When a production system blocks user input or flags a response, it should give informative, constructive feedback that helps the user understand why the message was flagged and how to rephrase it appropriately. Anthropic's moderation examples deliver this through the `explanation` field, which the prompt asks Claude to include in its JSON reply when there is a violation. In the Python examples, `assessment` is that parsed reply:

```python
contains_violation = assessment["violation"]
explanation = assessment.get("explanation") if contains_violation else None

if contains_violation:
    print(f"Explanation: {explanation}")
```

The marketplace's developer can display that text in the banner in place of the generic error.